**What does "prefix" mean in a Claude API cost review, and what am I supposed to look at there?**

The prefix is the system prompt plus the tool schemas, the definitions that describe your tools to Claude. When you estimate input cost from code, make three checks. First, size both parts: how large the system prompt is and how many tokens the schemas take. Second, look for dynamic values interpolated into them, such as timestamps or request IDs. Third, ask whether every request needs every tool it sends. An app that attaches its whole tool catalog to a request needing only an order lookup is the kind of case that third question catches.